`stop-agent-on-close.yml` in Anthropic's archived riv2025-long-horizon-coding-agent-demo needs four edits for a new deployment, according to the repository's LEARNINGS.md. `AWS_ACCOUNT_ID` and `AWS_REGION` are passed as `env:` vars to the Python step. The hardcoded fallback is removed from `os.environ.get('AGENTCORE_AGENT_ID', '<RUNTIME_ID>')` so the script fails loudly if the value is missing. The call `boto3.client('bedrock-agentcore', region_name='us-east-1')` is changed to use `os.environ['AWS_REGION']`. The ARN is constructed from env vars:

```python
AGENT_ARN = f"arn:aws:bedrock-agentcore:{os.environ['AWS_REGION']}:{os.environ['AWS_ACCOUNT_ID']}:runtime/{os.environ['AGENTCORE_AGENT_ID']}"
```